The credentials an application uses to call Claude have no need to reach the shell where Claude's requested commands execute. Anthropic's Python example for the Claude API bash tool drops them at launch by starting bash through `env`:

```python
unset = [arg for key in keys for arg in ("-u", key)]
self.process = subprocess.Popen(
    ["/usr/bin/env", *unset, "/bin/bash"],
    stdin=subprocess.PIPE,
    stdout=subprocess.PIPE,
    stderr=subprocess.STDOUT,
    start_new_session=True,
    text=True,
)
```

Each entry in `keys` becomes a `-u` argument pair that unsets that variable. The three entries are `ANTHROPIC_API_KEY`, `ANTHROPIC_AUTH_TOKEN` and `ANTHROPIC_IDENTITY_TOKEN`.